Sofia, a backend developer at a publishing house, has loose pieces in a Python notebook: a downloaded prompt, a Claude connection, a tools list and two helpers that format tools and past tool calls as text. She needs to join them into one agent.

The Claude Cookbook tutorial "Claude RAG agents with LangChain v1" (March 14, 2024, `langchain` 0.1.11) assembles its XML agent with LangChain Expression Language (LCEL), joining stages with `|`:

```python
from langchain.agents.output_parsers import XMLAgentOutputParser

agent = (
    {
        "input": lambda x: x["input"],
        "chat_history": lambda x: x["chat_history"],
        "agent_scratchpad": lambda x: convert_intermediate_steps(x["intermediate_steps"]),
    }
    | prompt.partial(tools=convert_tools(tools))
    | llm.bind(stop=["</tool_input>", "</final_answer>"])
    | XMLAgentOutputParser()
)
```

The input mapping comes first, then the prompt with its tools filled in, then the LLM with stop strings, and last the parser. Here `llm` is `ChatAnthropic` with `claude-opus-5-5`, `convert_intermediate_steps` writes tool calls and results as XML, and `convert_tools` writes `name: description` lines.